**Q: Example of a vague startup problem versus a testable one?**

Anthropic's Founder's Playbook offers a pair from legal work. The version it calls not meaningfully testable is "Contract review takes too long." The version it calls very testable reads: "In-house legal teams at mid-market companies spend 3+ days per contract review cycle because redlines are managed across email threads rather than a single version-controlled document." The second statement names a specific group, puts a number on the time spent, and proposes a cause, and each of those can be checked. The sentence is an example hypothesis that illustrates an exercise in which founders work with Claude to sharpen a problem statement, so the 3+ days figure is not a reported research finding.